Priya runs infrastructure for a small logistics firm. One of its tool servers accepts a fixed API key, and she wants that key described in Terraform alongside everything else. She asks which settings she has to work with.

In the Anthropic Terraform provider, which is in public beta, the `anthropic_beta_vault_credential` resource represents a credential stored in a vault. Its `auth.static_bearer` block covers a fixed token sent to an MCP server, and it has three arguments, all listed as optional: `mcp_server_url`, `token_wo` and `token_wo_version`. The first names the server, the second carries the token, and the third is a number she changes to resend the token.

```terraform
auth = {
  static_bearer = {
    token_wo         = "bearer_exampletoken"
    token_wo_version = 1
    mcp_server_url   = "https://example-server.modelcontextprotocol.io/sse"
  }
}
```

Because `token_wo` is write-only, setting it requires Terraform 1.11 or later.